The supplier-quote-request skill in Claude for Manufacturing treats single-source risk as a finding in its own right. If exactly one qualified supplier exists for a part, Claude is told to flag it loudly, and the skill says this is usually more important than the sourcing package it appeared in. With one qualified supplier, a quality problem at that supplier stops production with no path around it. The skill describes sourcing an alternate as insurance, and says the moment the need is discovered is the moment it is too late to get it.